**`StopReason::EndTurn` in Rust batch results**

`StopReason::EndTurn` is the stop reason that signals normal completion of a message in the Claude API Rust SDK. It matters for the Message Batches API because a `MessageBatchResult::Succeeded` result may still contain a message that was refused or cut off. Match `result.message.stop_reason` against `Some(StopReason::EndTurn)` before reading `result.message.text()`.

```rust
if let MessageBatchResult::Succeeded(result) = line.result {
    match &result.message.stop_reason {
        Some(StopReason::EndTurn) => println!("{}", result.message.text()),
        other => eprintln!("Stopped: {other:?}"),
    }
}
```